Grades at a coding bootcamp used to wait for an instructor's approval before the Claude agent published them. After a developer added one input field to the publishing function, the approval prompts vanished, with no error anywhere.

In Claude Managed Agents, an update replaces `tools`. The publishing function is a custom tool, run by the bootcamp's application, and the update sent it without `permission_policy`. That silently reset the policy to the default, `always_allow`. The policy has to be sent again whenever an update includes the tool:

```json
{
  "tools": [
    {
      "type": "custom",
      "name": "publish_grade",
      "description": "Publish a student's grade to the course portal.",
      "input_schema": {
        "type": "object",
        "properties": {
          "student": { "type": "string" },
          "grade": { "type": "string" },
          "comment": { "type": "string" }
        },
        "required": ["student", "grade"]
      },
      "permission_policy": { "type": "always_ask" }
    }
  ]
}
```

Any other tools the agent needs belong in the same list.